Before a school's timetable files get overwritten, the vice-principal wants to see each change. The developer of the scheduling agent, built on Claude Managed Agents, let the server evaluate every tool call and assumed that edits would therefore reach her first.

That assumption is wrong. Under the `auto` permission policy, a call that the server determines to be safe runs before any person sees it, and its effects may not be reversible. `auto` is not a human checkpoint. The policy for mandatory review is `always_ask`, set on each tool whose calls a person must check. Those calls pause until the client answers with a `user.tool_confirmation` event.

```json
{
  "type": "agent_toolset_20260401",
  "default_config": { "permission_policy": { "type": "auto" } },
  "configs": [
    { "name": "write", "permission_policy": { "type": "always_ask" } },
    { "name": "edit", "permission_policy": { "type": "always_ask" } },
    { "name": "bash", "permission_policy": { "type": "always_ask" } },
    { "name": "web_fetch", "enabled": false },
    { "name": "web_search", "enabled": false }
  ]
}
```

`bash` is included because shell commands can change files too.